# Post-Incident Review: 400 Errors After Refusals on a Claude Fast Mode Service

**What happened.** A C tutoring service called Claude Opus 5.5 in fast mode (`speed="fast"`) through the Anthropic Python SDK. Its client-side fallback, in which `BetaRefusalFallbackMiddleware` retries a refused request on another model, had an entry that held only a model name. That model had no fast mode, so refused requests ended in a 400 error.

**Cause.** When an entry omits `speed`, the middleware carries `"fast"` into the retry, and a model without fast mode rejects it with a 400. The middleware's extra resend did not help. It sends the retry once more without `speed` only after a 429 or 529 error, and only for an entry that left `speed` out. An entry that states `"fast"` stays fast only.

**Fix.** The team gave the entry a `null` speed (`None` in Python, not `"standard"`), which strips the field from the retry, and chose Claude Opus 4.8 as the backup:

```python
from anthropic import Anthropic, BetaRefusalFallbackMiddleware

client = Anthropic(
    middleware=[
        BetaRefusalFallbackMiddleware([{"model": "claude-opus-4-8", "speed": None}]),
    ],
)

response = client.beta.messages.create(
    model="claude-opus-5-5",
    max_tokens=1024,
    speed="fast",
    messages=[{"role": "user", "content": "How do I prevent buffer overflows in C?"}],
)
print("Served by", response.model)
```

A refused call now reaches Claude Opus 4.8 at standard speed, and `response.model` identifies whichever model answered.

**Monitoring gap.** The dashboard records `usage.speed`, the field that reports which speed ran. For streamed responses that value is fixed at the first event. If a fallback model takes over partway through a stream, no field reveals its speed, so those rows now carry an "unknown fallback speed" label.